Marcus, a platform engineer at a startup with a Console organization, is scripting invitations for four new colleagues: an accountant, two developers and a new engineering manager who should be an administrator. He plans to send all four from one script.

The Claude API's Create Invite endpoint, `POST /v1/organizations/invites` (a beta organization endpoint), sets each person's access through its `role` parameter. In Console and API organizations, the accepted values are `user`, `developer`, `billing` and `claude_code_user`. The accountant can be invited with `billing`, and the developers with `developer` or `claude_code_user`:

```json
{"email": "accounts@example.com", "role": "billing"}
```

The manager is the exception. The `admin` role cannot be assigned through the API, so the script cannot make her an administrator with an invite.